When the Claude Code binary does not suit the machine, the error text identifies the cause. Binary incompatibility on macOS appears as `Abort trap`, `dyld: cannot load` or `dyld: Symbol not found`. A WSL1 native-binary regression shows in WSL as `cannot execute binary file: Exec format error`. A mismatch in architecture or CPU instruction set produces `Illegal instruction`, and the wrong binary variant for the system produces `Error loading shared library`.